A four-person company has built an MCP server for its farm-management software. Marek, the lead developer, wants Claude users to be able to find it by browsing a catalog.

The place for that is the Claude Connectors Directory, one catalog of MCP servers serving claude.ai, Claude Desktop, Claude Mobile, Claude Code, and Cowork. Organizations can submit their servers for review and inclusion in three steps:

1. Review the submission guidelines.
2. Ensure the server meets security and compatibility standards.
3. Submit through the developer portal at claude.ai/directory/manage.

Submitting is open to anyone on a paid Claude plan, with an Owner submitting on Team and Enterprise plans, and role and organization requirements apply. Marek should also know that all directory connectors are subject to the Anthropic Software Directory Policy and the Anthropic Software Directory Terms.